**Unrecognized top-level fields in a Claude Code `plugin.json`**

An unrecognized top-level field in `plugin.json`, the manifest of a Claude Code plugin, does not block the plugin. Claude Code strips the field and loads the plugin without it. The `claude plugin validate` command reports each such field as a warning. This leniency covers top-level keys; an unknown key inside a `userConfig` option, `channels` entry, `lspServers` config or `monitors` entry is an error.